**Writing a runbook for orphaned volumes in self-hosted Claude Managed Agents on GKE (session deleted, never archived). What order do the commands go in?**

Find, confirm, delete. First pull the ID, which follows `session_id`, from the dispatcher's log:

```bash
kubectl -n cma logs deployment/cma-dispatcher --since=6m \
  | grep "could not check the claim's session" | grep "403 Forbidden"
```

Next, with the server's port forwarded and `ANTHROPIC_API_KEY` set, confirm the deletion:

```bash
ant --base-url http://127.0.0.1:8400 beta:sessions retrieve --session-id <session-id>
```

Continue only on `404 Not Found` with `Session not found`. A printed session means it isn't deleted, so stop there. Finally, delete the object that owns the volume:

```bash
kubectl -n cma delete sandboxes -l anthropic.com/session-id=<session-id>
```

The session's files go with it unless the reclaim policy is `Retain`. Outside GKE, write `sandboxclaims` instead of `sandboxes`.